To get agents their OAuth access tokens again after rolling back self-hosted Claude Managed Agents to a release that supports workload authorization grants (beta), two jobs are needed. Any `wag` vault credential that has disappeared or changed gets replaced through the ordinary procedure for giving an agent access to an MCP server. On the server side, the setting to configure is `agent_identity.wag`.